**Glossary of fallback credit terms**

**Fallback credit.** A beta Claude Platform feature for the case where one model refuses a request and the developer tries again on another model. It spares the developer from paying to cache the same conversation twice, and using it carries no fee.

**Fallback model.** The model that receives the retry.

**Credit token.** What a refusal hands back so that the retry can claim the credit. A refusal carries one only when the original request included the beta header `fallback-credit-2026-07-01`, so the header belongs on any request that could be refused. The token lasts 5 minutes. A retry sent after it expires pays the cache write price.

**Credit amount.** How much of the retry's prompt gets the discount. It is measured on the prompt as the fallback model counts it, and it can never be more than the refused request read from its own cache. The cache is valued at the 5-minute write price.

**Continuing.** Retrying from the refused request's partial response instead of starting over. The fallback model then writes only the rest of the answer, and server tools that had already finished aren't charged again. The partial response that is sent back is billed as normal input.

**Best-effort retry.** A retry that still goes through when its token fails. The call succeeds and is charged at the normal price, so a successful response doesn't prove that the credit applied. The cause of the token failure appears in `usage.fallback_credit.status.reason`, a field worth logging.